**I'm reviewing a Go pull request that federates our SPIRE workload to the Claude API. It reads four environment variables. Is that everything WIF has to configure?**

```go
option.WithFederationTokenProvider(fetchJWTSVID, option.FederationOptions{
	FederationRuleID: os.Getenv("ANTHROPIC_FEDERATION_RULE_ID"),
	OrganizationID:   os.Getenv("ANTHROPIC_ORGANIZATION_ID"),
	ServiceAccountID: os.Getenv("ANTHROPIC_SERVICE_ACCOUNT_ID"),
	WorkspaceID:      os.Getenv("ANTHROPIC_WORKSPACE_ID"),
})
```

There is more. Configuring Workload Identity Federation (WIF) spans environment variables and profile configuration, and WIF has validation rules and errors of its own. The WIF reference specifies all four areas.

Those variables aren't the whole set either: `ANTHROPIC_IDENTITY_TOKEN_FILE` points at a file holding the identity token. Here, `fetchJWTSVID` is instead a function that fetches the token from SPIRE for the Anthropic Go SDK. On errors, a failed exchange can return an opaque `401` `authentication_error` with the message `Authentication failed`; the authentication history page in the Claude Console shows the deny reason.